**Q: `Not uploading this working tree:` appears and no session starts. Ubuntu, running `claude --cloud`. Why?**

Claude Code tried to bundle your local repository and upload it for a cloud session, and your checkout didn't meet the requirements. On macOS, Linux, and WSL, the upload needs git 2.31 or later and a checkout layout that it supports. When either is missing, Claude Code doesn't start the session.

Read the rest of the error, because it names the cause and says what to change. If the installed git is older than 2.31, update git and retry. If the layout is the problem, such as starting inside a submodule, start from the main checkout of a clone made with a plain `git clone`.